Before optimizing her long-document tool, a performance engineer named Hana wants an honest "before" number to compare against. She plans to adopt prompt caching in the Claude API, which stores and reuses prompt context when a content block carries `cache_control`. For the baseline she leaves that parameter out, and Claude then processes every input token normally.

The Claude Cookbook tutorial of August 14, 2024 did this with `claude-sonnet-4-5` and the Anthropic Python SDK. Without `cache_control`, the model processed all of the roughly 187k tokens of Pride and Prejudice, and usage showed 187,363 input tokens.

```python
response = client.messages.create(
    model="claude-sonnet-4-5",
    max_tokens=300,
    messages=[{
        "role": "user",
        "content": [
            {"type": "text", "text": "<book>" + book_content + "</book>"},
            {"type": "text", "text": "What is the title of this book? Only output the title."},
        ],
    }],
)
```

Here `book_content` holds the book's text.